Combining data from several sources and working with it inside an AI chat is one of the uses advertised in the Claude plugin marketplace on claude.com. The same listing names three activities that happen directly in Claude: analyzing, exploring and automating insights. It calls the combining step "Blend data across sources," and the plugin it describes is Coupler.io.